**How to recover when Claude's JSON output is truncated**

This procedure applies to structured outputs on the Claude API, where a request supplies a JSON schema in `output_config` and the reply is meant to follow it.

First, confirm the cause. A response that was cut off by the token limit has `stop_reason: "max_tokens"`. Do not rule this out because the output looks small: the response can stop before reaching the limit, and its text might be short or even empty. Truncated text might not match your schema, so it should never reach a parser.

Second, send the request again with a larger limit. The parameter is `max_tokens`, spelled `maxTokens` in the Java and PHP SDKs and `MaxTokens` in C# and Go. Allow about twice the output that you expect, and include thinking in the estimate. Thinking tokens count toward the limit, and many models have thinking on by default. Output that the response doesn't return can also use up part of it. If you expect roughly 1,000 tokens of thinking and JSON combined, a limit near 2,000 follows the guideline.

Third, parse only on `end_turn`, as this Python SDK example does:

```python
import json
import anthropic

client = anthropic.Anthropic()

response = client.messages.create(
    model="claude-opus-5-6",
    max_tokens=2048,
    messages=[{"role": "user", "content": "Extract the name: John Smith wants a demo."}],
    output_config={
        "format": {
            "type": "json_schema",
            "schema": {
                "type": "object",
                "properties": {"name": {"type": "string"}},
                "required": ["name"],
                "additionalProperties": False,
            },
        }
    },
)

if response.stop_reason == "end_turn":
    texts = [block.text for block in response.content if block.type == "text"]
    print(json.loads(texts[-1])["name"])
elif response.stop_reason == "max_tokens":
    print("Cut off: retry with a higher max_tokens")
else:
    print(f"No usable output: {response.stop_reason}")
```

The final branch catches every other stop reason, since none of them guarantees JSON that matches the schema.